Cases for one provider keep scoring low in the eval of a Claude-powered app, though successive rounds aimed at different features. Or reviews flag an identical issue each round despite edits. Both patterns suggest that piling on content misses the cause, and the same holds for a lagging language. Gathering scattered copies of a fact into a single table, dividing one oversized file, or correcting the routing addresses it. In `/claude-api hillclimb`, failures with these signs go in the structural bucket, whose remedy is to reorganize the artifact being tuned.